**Survey build in the Claude Code Migration Kit: can the fixers and reviewers just use whatever model my session is already on?**

Not without recording it. Anthropic's prompt for that step, `prompts/05-survey-build.md`, assigns models explicitly. Fixers, the agents that write patches for build errors, run on `[fixer model]`. Reviewers, the agents that check those patches, run on `[reviewer model]`. Both placeholders are filled from the Model plan signed off at the feasibility gate. If an agent inherits the session's default model instead, the prompt counts that as a deviation from the plan, and the deviation must be logged.